"I only need to know how slow each call is and how many tokens it burns," says the maintainer of a trivia-night question generator. He has been planning a wrapper that logs durations and counts by hand.

OpenTelemetry tracing for the Claude API and the Anthropic SDK gives him that in its default content mode, Metadata only, written `metadata_only` in the SDK. The content mode decides what goes into spans, the individual steps of a trace. In Metadata only, spans hold identifiers, timing, status and token counts, and they omit model prompts and responses.

Some text still appears, namely text that he chose himself. Examples are the names and descriptions of his agents and tools and the names of his MCP servers. A tool description he wrote can therefore show up in his observability platform, while the generated questions won't.